**Q: To keep my chat history tidy, I was planning to store only the answer text from each Claude API reply and throw out the empty-looking bits. Any reason not to?**

Yes, keep everything. Claude's reply arrives in pieces called blocks, and your app should save every block in the conversation history exactly as Claude sent it, even the ones that look empty.

Besides text blocks, which contain the answer, a reply can include thinking blocks, which contain Claude's thinking before the answer. When your app sends the thinking blocks back with the next message, Claude can build on that thinking. Appearances mislead here: with Claude Opus 5.6, thinking blocks look empty by default but still hold the full thinking in encrypted form. Filter down to text blocks only for what you display to people.